The quarterly summaries from a housing cooperative's bookkeeping agent need to follow house conventions from day one, and the treasurer doesn't want to spend early sessions teaching them. In Claude Managed Agents, a memory store (public beta) holds text documents across sessions, and it can optionally be filled before any session runs. In Python:

```python
client.beta.memory_stores.memories.create(
    store.id,
    path="/formatting_standards.md",
    content="All reports use GAAP formatting. Dates are ISO-8601...",
)
```

The store ID is the first positional argument, and the memory, a single text file of up to 100KB, is created at the given `path`. An occupied path returns `409`. The SDK sets the `agent-memory-2026-07-22` beta header on this call automatically; adding `managed-agents-2026-04-01` as well returns a 400. Sessions created with the store in `resources[]` then have the file available.